A reference to `latest` resolves to a Skill's newest Skill Version. To see the ID of that version from Terraform, read the Skill with the Anthropic Terraform provider's `anthropic_beta_skill` data source and use its read-only `latest_version_id` attribute. Every Skill has one version or more, so the value is never left unset.

```terraform
data "anthropic_beta_skill" "mine" {
  find_one_by = {
    source = "custom"
  }
}

output "newest_version_id" {
  value = data.anthropic_beta_skill.mine.latest_version_id
}
```